"I'll click either one and fix it later," thinks a developer at a ticketing company as a form asks about a Google Cloud project she is linking. The project runs a Claude feature that answers ticket buyers' questions.

The form is the Enterprise Frontier Safeguards (EFS, in beta) application in Anthropic's Verification Portal. When an applicant links a cloud account there, the portal can ask whether the account is for internal use or customer use. A guess is costly, because changing the answer afterward can take a support request.

She should find out who really uses what runs in each account before linking it. Products for people outside the company count as **Customer use**, which describes the ticket buyers' feature. Her cloud admins hold the account IDs, and the product team knows whether outsiders use each product.